**A shipping address typed into a tool call**

An address that appears in Claude's tool call shouldn't be acted on as it stands when the step is risky. The application can compare it with a list that it maintains, or redesign the tool so that Claude supplies only an ID and the address comes from stored records. Payees and URLs get the same treatment. This is one of the safeguards for async tools on the Claude Messages API, where results of slow calls arrive later in the conversation.

```python
# Application code (Python): check against a kept list
allowed = address in known_addresses
```